**Q: How would you structure the code for Claude's browser use tool so I can swap my browser automation later without rewriting everything?**

Split the tool-call step in two. The first part is a set of member handlers, one per operation such as `navigate` or `screenshot`, that wrap your automation and return the result content: text, or an image block for screenshots. The second is a batch processor. It runs the turn's `tool_use` blocks in order, dispatches each to a handler, echoes `toolset_name` on every `tool_result`, and applies the halt rule: after the first failure, later calls are skipped and answered as errors. A standard agent sampling loop calls that processor, with `browser_toolset_20260801` in the Claude API request's `tools`. The automation-specific code then sits in the handlers.